**Starting Claude Code's background processes through a company launcher**

*Programs at my workplace are started through an in-house launcher. How do I get the processes Claude Code spawns in the background to go through it?*

Set `processWrapper`, available on macOS and Linux from Claude Code v2.1.210. It belongs in user or managed settings only, so project and local files are out of its scope.

```json
{
  "processWrapper": "/opt/corp/launcher --profile claude"
}
```

The string is an argv prefix, such as an absolute path with optional arguments. Claude Code puts it in front of the background processes it starts and appends its own command line when running the launcher. Your launcher has to `exec` into Claude Code and follow the launcher contract. With the key unset, which is the default, background processes start unwrapped.